A developer mapping out Claude Managed Agents will find endpoints for three of its four building blocks. Defining what an agent can do happens at `/v1/agents` (the Agent). Running a stateful interaction happens at `/v1/sessions` (the Session). Describing how containers are provisioned happens at `/v1/environments` (the Environment). The place where bash, file operations and code actually execute has no matching URL: that is the Container, a core concept without a dedicated endpoint.